A TV, kiosk or IoT device that has no browser still has a way to authorize with Zoom: the grant type `urn:ietf:params:oauth:grant-type:device_code`, which belongs to Device Flow. A Team Chat bot, and only that scenario, uses `client_credentials`, the grant type of the Chatbot flow. These two assignments are made in the OAuth decision matrix of the partner-built Zoom plugin for Claude, which lives in the GitHub repository anthropics/knowledge-work-plugins.